Four Opus models (Claude Opus 4.5, Claude Opus 4.6, Claude Opus 4.7, and Claude Opus 4.8), together with Claude Haiku 4.5, Claude Sonnet 4.6, and Claude Fable 5, make up a list of seven. These are the models on which the Claude API's Messages API supports service tiers, the legacy feature that includes Priority Tier. Using Priority Tier on any of the seven also takes a capacity commitment that the organization already holds, as none can be newly purchased.